**`gcloud auth application-default login` for Claude Desktop on 3P**

`gcloud auth application-default login` is the command behind gcloud sign-in, one of the ways Claude Desktop on 3P (19.9903.0 or later) authenticates to Claude Models on Google Cloud (Anthropic managed), the Claude API operated by Anthropic and billed through Google Cloud. Install the gcloud CLI on each device. Each user then runs the command in a terminal and signs in when the browser opens:

```bash
gcloud auth application-default login
```

The command stores that user's Application Default Credentials on the device. After the sign-in expires, the user reruns it.